Slack incoming-webhook URLs carry their secret in the URL path, and that rules them out as vaulted secrets in Claude Managed Agents (beta). Any other endpoint with a secret in its path is ruled out too. Header-based auth avoids the problem, so a Slack integration should use a bot token in `Authorization` via `chat.postMessage`. The limit comes from how `environment_variable` vault credentials work: the sandbox holds a placeholder, and substitution of the real value covers headers and body only, never the path.